A veterinary clinic's booking site is built with Razor Pages, and its developer, Leila, has been asked to let front-desk staff view appointment reports in the browser and adjust the layouts there too. She is unsure what her startup code needs.

The devexpress-reports-aspnetcore skill, part of the Dx Reporting plugin in the Claude marketplace, is written for this job. It is for integrating the DevExpress Report Viewer and Report Designer into ASP.NET Core MVC and Razor Pages, so her project type is one of the two it names. The skill covers configuring `Program.cs` with `AddDevExpressControls` and `ConfigureReportingServices`, and registering client assets. The Report Viewer answers the viewing request and the Report Designer answers the layout request. Leila gets the skill by adding the plugin through the listing's "Add to Claude" link.